**Q: A colleague told me Claude Desktop on 3P won't work unless our LLM gateway has an endpoint that lists models. Ours doesn't have one. Are we stuck?**

No, your colleague is mistaken. For Claude Desktop on third-party (3P), the `GET /v1/models` endpoint on a self-hosted gateway is optional. When the gateway implements it, Claude Desktop calls it to discover which models are available. When the gateway doesn't, you as the administrator list the models yourself, using the `inferenceModels` setting with the full model IDs that your gateway accepts. The endpoint you can't skip is `POST /v1/messages` from the Anthropic Messages API, with streaming and tool use.